# Code review: porting a Create Workspace script to Google Cloud (Anthropic managed)

A shell script that called Create Workspace, a beta organization endpoint of the Claude API, at `api.anthropic.com` was being moved to Google Cloud (Anthropic managed). The submitted change swapped only the host name:

```bash
curl https://claude.googleapis.com/v1/organizations/workspaces \
    -H 'Content-Type: application/json' \
    -H 'anthropic-version: 2026-10-21' \
    -H "Authorization: Bearer $ANTHROPIC_API_KEY" \
    -d '{"name": "Workspace Name", "display_color": "#6C5BB9", "tags": {"env": "prod", "team": "platform"}}'
```

**Comment on the URL.** The host `claude.googleapis.com` is the right replacement for `api.anthropic.com`, but the path is incomplete. On this platform the familiar `/v1/organizations/workspaces` comes last, after the prefix `/v1/projects/<Google Cloud project>/locations/global/claudeOrganization/invoke`.

**Comment on the credential.** The script still sends `$ANTHROPIC_API_KEY`. A request on Google Cloud (Anthropic managed) authenticates with a Google Cloud access token, which `gcloud auth application-default print-access-token` prints. The header name and the `Bearer` scheme stay as they are.

**Comment on the other headers.** Both `Content-Type: application/json` and `anthropic-version: 2026-10-21` can remain. Together with the corrected `Authorization` header, they make up the three headers that the Google Cloud example request carries.

**Comment on the body.** No edits are needed in the JSON, which names the Workspace, sets its color in the Anthropic Console and attaches two tags.

The revised version, approved after both fixes:

```bash
curl https://claude.googleapis.com/v1/projects/$ANTHROPIC_GOOGLE_CLOUD_PROJECT/locations/global/claudeOrganization/invoke/v1/organizations/workspaces \
    -H 'Content-Type: application/json' \
    -H 'anthropic-version: 2026-10-21' \
    -H "Authorization: Bearer $(gcloud auth application-default print-access-token)" \
    -d '{"name": "Workspace Name", "display_color": "#6C5BB9", "tags": {"env": "prod", "team": "platform"}}'
```

The environment that runs the script now has to define `ANTHROPIC_GOOGLE_CLOUD_PROJECT` and have the `gcloud` command available.